# Troubleshooting custom tools in the Claude Agent SDK

These entries cover custom tools, the functions you define with `@tool` in Python or `tool()` in TypeScript. A tool's handler is the async function that runs when Claude calls it, and several of the fixes below change what the handler returns.

**Symptom: when the tool fails, Claude is shown a raw exception.**
Fix: catch the failure in the handler, write the explanation yourself, and return it with `isError: true`. The flag tells Claude that the tool failed, which lets it react, and the wording that Claude reads is under your control.

**Symptom: the tool produces a chart or a file, but the handler only returns text.**
Fix: use another block type. Each entry in the `content` array has a `type`, and five values are valid: `"text"`, `"image"`, `"audio"`, `"resource"` and `"resource_link"`. Images and files go in `image` or `resource` blocks.

**Symptom: the result is a sentence, but you need machine-readable data.**
Fix: add `structuredContent` to the returned object. This optional field holds a JSON object. Keep returning `content` as well, because `content` is required and `structuredContent` travels alongside it.

**Symptom: you want Claude to run several lookup tools in parallel.**
Fix: mark those tools with the annotation `readOnlyHint: true`, which lets Claude call them in parallel. Apply it to tools with no side effects. A temperature lookup qualifies, while a tool that writes a database row does not.